**Questions and Answers: StudyFetch's Reported Results with Claude**

*What is StudyFetch, and how large is it?*
Anthropic's case study lists StudyFetch as a small company in the education industry, located in North America and using the Claude Platform. It transforms educational content into personalized learning experiences. The case study reports that, with Claude, it scaled to serve millions of students around the world.

*How quickly did it adopt new Claude capabilities?*
New Claude releases and features were typically implemented within 48 hours of release. The case study calls this an agile approach to innovation and says it helped StudyFetch keep its competitive edge in AI-powered education.

*What evidence of student engagement was reported?*
Some students maintained study streaks of over 240 days. The case study attributes this engagement to two things StudyFetch implemented: interactive learning and spaced repetition, which is the practice of reviewing material at intervals to retain it.

*Does StudyFetch treat engagement as the goal?*
CEO and co-founder Esan Durrani said it does not stop there: "Our goal isn't just engagement, it's actual learning." He also claimed, "Students spend hours on our platform because they're truly mastering the material."

*Was anyone studying the effect on learning?*
When the case study was published, StudyFetch was expanding its research initiatives by collaborating with institutions like Emory University. Emory was piloting StudyFetch's software to quantify and validate the impact of AI on learning outcomes.